# Questions and Answers: Administering Inference Hooks for Claude Enterprise

Inference hooks route prompts from Claude Enterprise products to a server the organization hosts, where they are checked against policy and allowed or denied before Claude responds. These are questions an administrator might raise when planning for the feature.

**Who in our organization can switch inference hooks on?**
Owners and Primary Owners can. The same two roles manage the feature after it is enabled.

**What do organizations typically use it for?**
Data loss prevention is one common use. Real-time transcript archival is another, and a third is enforcing policies that the organization has written for itself.

**Can the server look at a file before Claude stores it?**
Yes, on Enterprise plans. This capability is called file checks: when a user uploads a file to Claude, your server can check it before storage. Turning on inference hooks is not enough by itself, because file checks are off by default.

**Does Claude Duet participate?**
It does. Inference hooks also run in Claude Duet.

**We have written a policy that denies certain prompts. Should we count on it right away?**
Test it first. Run the policy in Claude Duet before you rely on it to block requests.

**Is a policy that denies prompts enough to guarantee that every prompt is checked?**
Not with the default settings. When your server is unreachable, returns an error, or does not answer in time, the request goes ahead unchecked unless "Failure handling" is set to block it.